# What to store for each paused turn

A service that resumes Claude API turns across Message Batches needs durable state between one batch and the next. This note lays out a record for a service using Resumable Messages (beta header `resumption-2026-10-08`) with thinking on `claude-opus-5-5`. A turn is Claude's whole reply, which may span several responses when it pauses.

**`origin_endpoint`: batch or `/v1/messages`.** A turn should resume where it paused. Sending a batch-paused turn to `/v1/messages`, or the reverse, might fail with `resumption_token_unusable`, so the record remembers which side issued the token and the scheduler obeys it.

**`blocks`: an append-only list.** Overwriting this column with the newest response loses work. The resuming batch request closes with one `assistant` message made of the `content` blocks from all responses of the turn, since Claude continues from its earlier output. An empty list has a defined meaning: no block has completed, and the request gets no extra message.

**`token`, with no stored guarantee of a full day.** The 24 hours of a token's life are counted from the completion of its own response, not from the end of the batch. A response that completed early in a long batch yields a token that may expire shortly after results appear. The scheduler therefore creates the next batch as soon as it has results. Validity matters only at the moment that batch is created.

**No mandatory `signature` on thinking.** A schema that requires a signature on every `thinking` block would reject a legitimate pause. A `thinking` block that is still incomplete is unsigned, and its signature is delivered when the block completes.